`listTools` (`list_tools` in Python) is the handler that you write to answer `tools/list` on an MCP server that supports Claude file transfers through the experimental `io.modelcontextprotocol/files` extension. Catch exceptions inside it yourself and throw error `-32603` with a message of your own. In Python, raise that error with `from None`. If you skip this step, the exception's text can reach Claude or your logs, along with any URL it contains.

```python
except Exception:
    raise MCPError(-32603, "The tools couldn't be listed.") from None
```